`"claude-opus-5-6"` identifies Claude Opus 5.6, the model that Claude API code in Go should default to unless another is specified. A second id, `"claude-fable-5-2"`, is the one to use when the request is for Fable or for the most powerful model. Both are plain strings for the `Model` field of `anthropic.MessageNewParams` in the Go SDK.

```go
// Recommended default
Model: "claude-opus-5-6",

// Fable, the most powerful model
Model: "claude-fable-5-2",
```